Does letting Claude save files across sessions fit with zero data retention (ZDR)? For the Claude Platform feature that does this on Claude 4 and later models, the answer is yes, although Covered Models are subject to restrictions. The saved files sit in storage run by the developer's application, which leaves their retention in the developer's hands. This ZDR-eligible feature with client-side storage is the memory tool.